**`stop_reason: "max_tokens"` in `advisor_tool_result`**

In the advisor tool (`advisor_20260301`, beta on the Claude Messages API), `stop_reason: "max_tokens"` inside an `advisor_tool_result` block's `content` means the advisor hit its output cap. It appears on both variants, `advisor_result` and `advisor_redacted_result`, for any advisor model, but only when `max_tokens` is set on the tool definition. Use it to decide between raising the cap and letting the executor model proceed with partial guidance.

```json
{
  "type": "advisor_tool_result",
  "tool_use_id": "srvtoolu_abc123",
  "content": {
    "type": "advisor_redacted_result",
    "encrypted_content": "EqQBCkYIBRgCIiQ3YTAwMjY1Mi1mZjM5LTQ1NGUtODgxNC1kNjNjNTk1ZWI3Y...",
    "stop_reason": "max_tokens"
  }
}
```